**Q: I thought only third-party consents moved from diligence to the closing checklist in Anthropic's corporate-legal plugin. Am I missing something?**

Consents are just one part. The diligence-issue-extraction skill in the claude-for-legal repository says its handoff to the closing-checklist skill is not limited to them, and it lists five kinds of pre-closing action:

1. Shareholder votes or other corporate approvals needed to close.
2. Regulatory filings and approvals.
3. Counterparty consents: change-of-control, anti-assignment and MFN-triggering (most favored nation).
4. Releases, terminations or pay-offs: employment releases tied to change of control, payoff letters and lien releases.
5. Escrow or holdback mechanics: an indemnity escrow, an R&W insurance deliverable, or a holdback tied to a specific issue.

Every finding tagged with a pre-closing action should reach closing-checklist.